**`temperature`, `top_p`, and `top_k` on current Claude models**

`temperature`, `top_p`, and `top_k` are sampling parameters that current Claude models, including Claude Haiku 5.5, do not accept. For that reason the insurance ticket classifier in the Claude Cookbook leaves them out of its Python `client.messages.create` call, and sampling runs at its defaults. Consistent predictions come instead from a constrained output format: the prompt asks for just the label in `<category>` tags, and a stop sequence ends the reply there.

```python
response = client.messages.create(
    messages=[{"role": "user", "content": prompt}],
    stop_sequences=["</category>"],
    max_tokens=4096,
    model="claude-haiku-5-5",
)
```